**Q: I've assumed that any Claude integration means my own backend has to define every tool and run every tool. Does MCP change that, or is it just a new name for the same setup?**

That assumption doesn't hold under the Model Context Protocol (MCP). Its architecture moves the burden of tool definition and tool execution off your server and onto specialized MCP servers. Both jobs shift: describing what a tool is and actually running it become the MCP server's work. Your application connects through an MCP client, the component that consumes what MCP servers expose. So MCP is a real change in where the tool work lives, not a relabeling of the setup where your backend handles everything.